**AdvisorWorld Reference Data: An Overview**

AdvisorWorld Reference Data is a plugin in the Claude marketplace, listed under claude.com/marketplace/plugins. Its subject is U.S. state taxation in three areas: income tax, estate tax, and inheritance tax. A user can look up this reference data for a state or set several states side by side. The data is sourced, and it arrives with field-level citations, meaning that citations attach to individual data fields, along with verification receipts.

Beyond lookup, the plugin performs three kinds of work. It compares jurisdictions. It lets a user inspect dataset versions and coverage. It also estimates state income tax, subject to one condition: the required inputs must be substantiated.

The plugin's handling of gaps and uncertain data is a defined part of its design. According to its marketplace listing, five kinds of value are kept distinct:

1. missing
2. uncited
3. unverified
4. pending-final
5. not-applicable

The listing states that none of these is ever silently treated as zero. A value that is absent from the dataset is therefore not merged with a value that does not apply, and a figure still pending finalization is not merged with one that lacks a citation. Each status stays separate, and none of them is quietly replaced by the number zero.